**Honestly, I'm nervous about an offer with a wrong salary reaching the candidate. How do I make sure Claude Cowork gives me a draft first?**

Say in the prompt that the output is for your review. The wording used in the offer-package prompt for Claude Cowork is:

```
Fill out the offer fields for my review
```

The phrase "for my review" makes the output a draft that you approve. Nothing goes to the candidate or to signature until a person has checked the numbers. Claude writes the filled offer back to your working folder, where it sits beside the comp approval and the offer template, so you can compare the figures against the approved ones before you move ahead.